Any newly posed or reworded key step gets tested for falsity in the round where it appears. One worker is asked to break it as written, either by constructing a counterexample explicitly or by showing that it implies something known to be false. The step in question is the "missing statement", the one claim the judge still needs to reach the goal, and the refutation query is required by item (c) of the Escalation rule in the math-proof plugin's `/math-proof:siege` skill.